A QA engineer, Dmitri, usually tests screens and endpoints. Now he has to say how the cloud setup itself will be checked, and where those checks live. `BUILD_PLAN_TEMPLATE.md` in the archived repository anthropics/riv2025-long-horizon-coding-agent-demo answers this in its `cdk_testing` part, which covers tests of the CDK stack, the code that defines the app's AWS resources. The tests go in `infrastructure/test/` and use `aws-cdk-lib/assertions`.

Dmitri's job in the plan is to describe what they should verify, in three categories. Resource counts come first, with the example "stack creates 1 HTTP API, 5 Lambda functions". Resource properties are next, with the example "Lambda runtime is nodejs20.x". The third category is IAM policy assertions. He would replace the example numbers and runtime with those of his own stack.